While sorting invoices, a food-truck owner typed her bank password into a bookkeeping assistant, and now she asks for it to be erased. Claude repeated it in one reply, and an API-written summary of older turns, a compaction block, contains it too.

On Claude models with preserved thinking, such as Claude Opus 5.5, editing history normally invalidates later thinking. Deleting a secret or personal data outranks that concern. In your stored Claude API conversation:

1. Remove the password from the message where she typed it.
2. Remove it from every message and summary that repeats it.
3. Delete the compaction block that holds it, and start from a summary you write.
4. Delete every `thinking` and `redacted_thinking` block after the password's first appearance.

Step 4 is needed because those blocks can repeat the text and can't be read or edited. The conversation continues without that reasoning.